Search results, Claude's feature for citing your own content through `search_result` blocks, can be used through two APIs on three platforms. Those platforms are the Claude API, Claude Platform on AWS and Claude Models on Google Cloud (Anthropic managed). On each, the Messages API and Managed Agents both have the status Available, for all models. Managed Agents is narrower in use: it accepts the blocks only in tool results, and its `agent.message` events carry no citations.